**Q: I was browsing Anthropic's anthropics/financial-services repo on GitHub and saw something called returns-analysis. What is it, and where does it live?**

It is a skill inside the valuation-reviewer agent plugin, at `plugins/agent-plugins/valuation-reviewer/skills/returns-analysis/SKILL.md`. Its job is to build quick sensitivity tables for evaluating private equity deals, showing IRR (internal rate of return) and MOIC (multiple on invested capital). The skill models how those returns move across five kinds of scenario: entry multiple, leverage, exit multiple, growth and hold period. Like everything in the repository, it drafts analyst work product for review by a qualified professional. The repository's README states that nothing in it constitutes investment, legal, tax or accounting advice.